A lab assistant app runs gene-sequence alignments that finish at unpredictable moments. Its developer is writing the function that assembles the next request and needs to know what travels alongside a finished alignment.

The app uses async tools on the Claude Messages API. It answered the call with `status: "running"`, and the outcome goes out as a late result, a `tool_result` block with the earlier `tool_use_id`. The rest of that `user` message depends on Claude's last response:

- After a response with tool calls, including a `wait` call, the late result goes in the message that answers them.
- After a response that ended the turn (`stop_reason` of `end_turn`), the late result can be the whole message, unless that response was empty.
- After a response with a server tool call or an MCP connector call that has no result yet, separate rules apply, so treat it as its own branch.